A semester's first week can be lost to fixing a tool's assumptions about a law school clinic when its configuration is generic, because students receive default filing conventions, a default supervision model and generic tone in client letters. That is the argument the cold-start-interview skill makes for answering setup questions specifically, so that new students have less to unlearn. The configuration it writes is read by `/ramp`, `/client-intake`, `/draft`, `/client-letter` and `/status`, five commands of the legal-clinic plugin in Anthropic's claude-for-legal repository.